**Snowflake picked Claude purely on model performance, and security didn't come into it. Correct?**

Not correct. Anthropic's case study on Snowflake says security played a crucial role in the decision, alongside Claude's performance in reasoning and coding. It describes strong alignment between Snowflake, which prioritizes security and privacy, and Anthropic, which is dedicated to building secure and reliable AI. With Claude running inside Snowflake's security perimeter, Snowflake customers can build and deploy AI applications while keeping their data governed.